**Q: Finance wants predictable Claude spend on our agents. Which controls count tokens, which count dollars, and can caching be targeted?**

Token counting and task budgets deal in tokens. Token counting tells you how many tokens a message holds before you send it. A task budget tells Claude how many tokens it has for a full agentic loop, so it can plan and finish before they run out.

The dollar control is a session budget: a hard US-dollar spending limit on one session, measured at public list prices. A Managed Agents budget's amount is in cents, so "500" means $5.

For caching, explicit cache breakpoints put `cache_control` on individual content blocks, letting you choose exactly what prompt caching stores. Cache read prices differ by model.